**I'm writing the help text for our settings screen. What should I tell customers they'll do to link, and who on their team should do it?**

Tell them to click the "Link your Claude organization" button in your product and then approve your app on Claude's approval page. The approver needs the Admin or Billing role in the customer's Claude organization, so point them to a colleague who holds one of those roles.

You can also reassure them about staff changes. In Linked billing, the beta Claude Platform OAuth feature behind this flow, the connection that linking creates belongs to the customer's organization. It is not owned by the individual who approved it, and it stays in place if that person leaves.